**A colleague told me the TRES balance validation skill checks every wallet we have, Bitcoin included, and hands back a report. Is that right?**

Only the report part is right. The `tres-asset-balance-validation` skill in the TRES Finance plugin for Claude Code validates wallet balances in TRES Finance against DeBank and produces a discrepancy report in two forms: an interactive HTML file and a PDF. Its coverage is narrower than your colleague described, because only EVM-compatible wallets are supported. The skill attributes that restriction to a DeBank limitation. A Bitcoin wallet counts as non-EVM, so it is skipped, along with exchange accounts and empty wallets.